**The PDF Viewer Plugin: Purpose and Design**

Anthropic's anthropics/knowledge-work-plugins repository on GitHub hosts plugins, which are bundles of skills, connectors, slash commands and sub-agents built for Claude Cowork and also compatible with Claude Code. One of them, the PDF Viewer plugin, lets a user view, annotate and sign PDFs in a live interactive viewer. Its README lists marking up contracts, filling forms with visual feedback, stamping approvals and placing signatures, with the user downloading the annotated copy afterward.

The plugin exposes four slash commands, meaning instructions that begin with a forward slash: `/pdf-viewer:open`, `/pdf-viewer:annotate`, `/pdf-viewer:fill-form` and `/pdf-viewer:sign`. The first of these, `/pdf-viewer:open`, opens a PDF in the interactive viewer. The other three handle markup, form fields and signature images respectively.

These features share one intended scope. The plugin is meant for interactive, visual workflows, in which someone wants to see the document, mark it up and leave with an annotated file. The README draws a boundary around that scope: a user who only wants Claude to summarize a PDF or extract its text should not use the plugin. Its stated reason is that Claude can read PDF files natively, which is faster for pure ingestion.

Underneath, the plugin depends on a local MCP (Model Context Protocol) server, the package `@modelcontextprotocol/server-pdf`. That server runs on the user's own machine via `npx`. No API keys are needed and no remote services are involved, and the PDF server starts automatically when the plugin loads.